**`ant beta:organization:claude-tag` and the SDK namespaces**

`ant beta:organization:claude-tag` is the `ant` CLI's entry to the Claude Tag API, and `client.beta.organization.claude_tag` is the SDK's. Both add the `anthropic-version` and `anthropic-beta` headers on the caller's behalf. Several SDK languages spell the namespace their own way:

```text
TypeScript  client.beta.organization.claudeTag
C#, Go      client.Beta.Organization.ClaudeTag
Java        client.beta().organization().claudeTag()
PHP         $client->beta->organization->claudeTag
Rust        client.beta().organization().claude_tag()
```

The API behind all of them is in beta and available to Claude Enterprise organizations only.